**I'm new to agentic coding and curious: what did the creator of Claude Code say changed most in his own workflow?**

Boris Cherny, Creator of Claude Code at Anthropic, said the biggest thing for him was no longer having to edit code. He made the remark in his Office Hours interview with Spotify's Niklas Gustavsson. In his earlier workflow, the model wrote maybe 70% or 80% of the code, depending on the model, and he always had to open an IDE (integrated development environment) to do the last-mile edits. Then, he said, "I just stopped having to do that." Gustavsson agreed about the scale of the shift and said it had completely inverted the way he works.